**Q: If the silent refresh fails in my Claude Desktop on 3P credential helper, I figured it should fall back to prompting the user and wait. Is that the right design?**

Not outside the `interactive` context. Claude Desktop on 3P sets the `CLAUDE_HELPER_CONTEXT` environment variable each time it runs the helper, the executable that prints the inference token. For any value other than `interactive` (that is, `mid-session-refresh`, `scheduled-task`, `setup-test`, or `background`), a well-behaved helper attempts its silent path, such as a cached token or a refresh-token grant. When that silent path fails, the helper should exit non-zero rather than block on user input.

The user still learns about the problem, because Claude Desktop treats a non-zero exit as a refresh failure and shows the failure to them.